"Respond in formal English. Don't use contractions, slang, or emojis." gives Claude a specific register and three things to leave out, whereas "be professional" only gestures at a goal. Concrete direction of the first kind is the recommended style when an Owner or Primary Owner on a Team or Enterprise plan writes organization instructions, the custom instructions that Claude follows across the organization.